The scaffold table in the English language arts reference of Anthropic's `k12-lesson-differentiation` skill pairs literacy tasks with a primary scaffold. Narrative reading comprehension gets a story map (character / problem / event sequence / resolution), and informational reading comprehension gets a main idea + evidence organizer. Text analysis (author's craft, structure) gets an annotation guide plus a "The author does ______ to ______" frame. Compare/contrast of texts or characters gets a T-chart or Venn with labeled categories. Vocabulary in context gets a word map (definition / example / non-example / sentence).